**We have a shared "engineering" Bundle in Claude Tag, attached to a workspace. It's not on-call and no channel owns it. What can people do to it by hand in read-only mode?**

They can't detach it from that workspace, and they can't delete it while it's attached there. For any Bundle that is neither the on-call Bundle nor a channel's own Bundle, read-only mode refuses manual attaching and detaching on channels, group direct messages, and workspaces, along with deletion while it's attached to one of them.

Elsewhere it stays movable. People can attach or detach it on the Slack defaults (Claude Tag's **Slack** page in claude.ai), for instance. These rules come from the Claude Tag API's read-only mode, in beta for Claude Enterprise organizations only.